**Q: For memory store calls in Claude Managed Agents, I assume I add the memory beta header on top of the usual one. Right?**

A: No, it replaces the usual one. Claude Managed Agents is in beta and is enabled by default for all API accounts. Its requests need this header, which the SDK sets automatically:

```
anthropic-beta: managed-agents-2026-04-01
```

On the `/v1/memory_stores…` endpoints, the docs now send `agent-memory-2026-07-22` in its place, according to Anthropic's launch-your-agent inventory as refreshed on 2026-09-21. Sending both values on a single call returns a 400 error, so each request carries only one of the two.